# Telling apart the descriptive fields of a hillclimb state

Several optional fields in a hillclimb v2 `state.json` help a reader interpret `report.html`, and they are easy to mix up. Hillclimb reporting belongs to the Claude API skill's eval tooling. The table sorts the fields by type and job.

| Field | Type | Job |
|---|---|---|
| `metrics_md` | string, markdown | Free-text rubric |
| `summary.narrative` | string, markdown | Running executive summary |
| `summary.headline_metric` | string, a metric id | Metric behind the split scores |
| `summary.best_variant` | string, a variant id | The best variant |
| `perf_fields` | `PerfField[]` | Runtime fields to surface |

**Two markdown strings.** `metrics_md` sits at the top level and holds the rubric as free text. `narrative` sits inside `summary` and reports on progress. A model writes it, replaces it after every round, and finalizes it as a 4-part summary. An explanation of how answers earn a score fits the first field, and an account of how the latest round went fits the second.

**Two ids.** `best_variant` and `headline_metric` hold identifiers rather than prose. The metric named in `headline_metric` is the one over which the `SplitScore` values `test`, `val` and `train` were computed, and it supplies the title of the score-by-split chart. Of those three scores, `test` is the headline and appears with CI bars.

**Runtime measurements.** `perf_fields` picks the runtime fields that the report displays, separately from the grading metrics. Leaving it out gives the renderer's default set: `cost_usd`, `in_tokens`, `out_tokens`, `web_searches`, `tool_calls` and `latency_s`. A team that cares only about latency could narrow it as follows.

```json
{ "perf_fields": [{ "id": "latency_s", "label": "Latency", "unit": "s" }] }
```